**What does the response look like after creating a group via the Claude Enterprise Admin API? I'm writing a parser for it.**

`POST /v1/organizations/rbac_groups` returns the new group object:

```json
{
  "type": "rbac_group",
  "id": "rbac_group_01UvWxYzAbCdEfGhIjKlMn",
  "name": "Engineering",
  "source_type": "direct",
  "role_ids": [],
  "created_at": "2026-07-09T18:00:00Z",
  "updated_at": "2026-07-09T18:00:00Z"
}
```

Expect `type` to be `"rbac_group"` and the `id` to begin with `rbac_group_`. The `name` is the one you sent. `source_type` is `"direct"`, the value for groups that your enterprise creates itself, as opposed to `"scim"` groups provisioned by an identity provider. `role_ids` is an empty array because a new group has no roles attached. Two timestamps, `created_at` and `updated_at`, complete the object.